Editors at a travel publisher paste the same house-style note into every new conversation: British spelling, metric units, no exclamation marks. Some forget, and others have personal preferences that say the opposite. Their administrator, Leila, wants the note applied for everyone using Claude Desktop on the company's third-party (3P) deployment.

The managed-configuration key `organizationInstructions` does this. It is a string, available since version 1.37937.0, and its text is appended to Claude's system prompt. It holds up to 3,000 characters. Claude is told that these instructions take priority over a user's personal preferences.

```json
{ "organizationInstructions": "Use British spelling and metric units. Avoid exclamation marks." }
```

Leila should treat the text as guidance that the model follows. It is not an enforced control, so it suits style and working conventions but should not be counted on as a technical block.